**Q: For our custom `cancel_contract` tool, can I write to the approvals table whenever the agent reports that the account owner agreed?**

Don't let the agent feed that table. In a Claude Managed Agents session with async tools (beta; the agent calls tools from scripts), a custom tool that takes a risky step should rely on approval records filled from the approver, and never from anything the agent sends.

In your case, the row gets written when the account owner actually approves, and the code behind `cancel_contract` checks for it before cancelling. The agent's report is a weak basis: tool results can carry outside text such as an email or a ticket, and while a call is open the agent might mistake that text for the call's result.